A parking app's JavaScript developers want to send drivers' questions to the company's Claude support chatbot, but the chatbot exists only as Python code in a colleague's repository. They ask where the integration should begin.

It begins with a simple API wrapper, the first step in bringing Claude into a support workflow. The wrapper puts the existing Python code behind an HTTP service, and Flask and FastAPI are two example frameworks for the job. The service's contract can stay small: it could accept the user input, such as "Why was I charged twice at the garage?", and return the Assistant response, meaning Claude's reply, in its entirety.

This step is needed because a real-time Claude support chatbot has to be deployed as an API service. The web interface that drivers see is the second step and follows once the wrapper exists.